**Who supplies an organization's plugins in Claude for Government**

When a Claude Desktop user in Claude for Government looks for the organization's plugins, the selection on offer was put there by administrators. They add these packages, each of which extends Claude with things like skills or slash commands. The deployment ships without a public plugin marketplace, so a user expecting an open, built-in catalog of plugins will not find one in Claude for Government.